Sofia has just pushed a managed configuration to a pilot group so that a security sensor installs in Claude's virtual machine (VM). Her OpenTelemetry collector shows nothing about it from Claude Desktop, not even an error.

Claude Desktop sends no EDR (endpoint detection and response) install record at all in three cases:

- The VM fails to start.
- The key `workspaceVmEdrPackagePath` isn't set. Before Claude Desktop 19.28495.0, the key is named `coworkEDRIntegration`.
- The key's name is misspelled in the managed configuration.

A typo in the name therefore produces silence, not a `lam_vm_edr_extension_install_failed` event. Sofia confirms that the VM starts, checks the app version on the pilot machines, and compares the key's spelling character by character. Silence alone doesn't identify the cause, since records can also be lost in delivery.